# Worked Example: Matching an Incident's Steps to Grafana MCP Server Tool Names

An engineer has added the Grafana MCP Server to Claude. The plugin is an MCP server, a provider of named tools, that gives access to Grafana dashboards, datasources, alerting and more. An alert has fired for a slow checkout service, and the engineer matches each step of the response to tool names on the plugin's list. The order of steps is the engineer's own.

1. **The alert.** The name that mentions an alert group is `get_alert_group`. For routing, rules and silences, the names are `alerting_manage_routing`, `alerting_manage_rules` and `alerting_manage_silences`.
2. **The people and the record.** The on-call question matches `get_current_oncall_users`. Opening an incident matches `create_incident`, and later updates match `add_activity_to_incident`.
3. **The investigation.** Slowness points to `find_slow_requests`, and errors in logs point to `find_error_pattern_logs`. Two further names mention Loki and Tempo: `analyze_loki_labels` and `diff_tempo_traces`.
4. **The annotations.** To review existing annotations and their tags, the engineer notes `get_annotations` and `get_annotation_tags`. Adding one matches `create_annotation`, and removing a mistaken one matches `delete_annotation`.

Across the four steps, the engineer has drawn on fifteen tool names: four for alerting, three for incidents and on-call, four for logs, traces and requests, and four for annotations.